**The attorney brief in the launch-review skill**

The launch-review skill in Anthropic's product-legal plugin (claude-for-legal GitHub repository) tells Claude to generate a 1-page brief when a non-lawyer user has not reviewed the launch with an attorney. The user brings the brief to one. It summarizes the launch, the findings by category, any open questions, the residual risk after conditions, and the three things to ask the attorney before the launch goes out.